At a staff meeting, a senior editor asks her director what people will still be doing once an AI tool drafts and assembles much of the material. The director wants to quote an executive whose company has tried it. Joel Hron, CTO of Thomson Reuters, addressed this in Anthropic's guide "Deploying Claude across your organization." His company piloted Claude Cowork with Claude Enterprise across teams that don't typically build software. Hron said that Claude Cowork "helps teams do work at a scale that was hard to justify before." On the part people play, he said the human role becomes "validation, refinement, and decision-making. Not repetitive rework." The director can offer this as Hron's view: people check the work, improve it and make the decisions, and they do not spend their time on repetitive rework.